# FAQ: Claude Code on Claude for Government after the November 2026 releases

**What does a `429` from the gateway mean for a Claude Code session?**
The gateway is the Claude for Government service that receives chat and token-count requests. Release 2026.11.06.1 made a breaking change so that it answers those requests with `429` and `Retry-After` when too many very large requests are in progress. Claude Code retries on its own, so a developer doesn't have to resend the request by hand.

**Web search stopped working on our network. Where should we look?**
Release 2026.11.03.1 changed how both Claude Code and Claude Desktop connect to web search. If a firewall or secure web gateway rule allows web search by URL path, the rule needs your Claude for Government address followed by `/gateway-api/mcp/web-search`.

**Did that change require a relaunch?**
In Claude Desktop it did. The app asked members with web search on to relaunch once after the release, and a relaunch is also what brings web search back after **Sign out everywhere**.

**Why might Claude Code's share of usage look smaller than before?**
Release 2026.11.10.1 changed the attribution of background work. Claude Desktop's automatic chat titles and similar background requests are counted under Claude Desktop, not Claude Code. The change applied to the **By product** table on the Analytics page and to the Organization Analytics connector.

**Were older Claude Code totals recalculated?**
No. Usage from before the change kept its original product, so earlier Claude Code figures still include the background requests that were counted there at the time.